**Sizing a database column for attestation comments pulled from the Compliance API Security posture endpoint. How long can they get, and what else sits beside them?**

Allow for 2,000 characters, the maximum length of `comment`. Make the column nullable: `comment` is `null` when no comment was saved, and also whenever the response's top-level `comments_status` is anything other than `available`.

In results from `GET /v1/compliance/organizations/{organization_id}/security_posture`, a control's `attestation` object carries three more fields. `state` tells you whether the attestation is in effect, `attested_at` is the RFC 3339 UTC time it was made, and `attested_by` identifies the person who made it. Store `comments_status` with each snapshot, because a `null` comment only means "no comment" when that field reads `available`.